**`max_tool_iterations`**

`max_tool_iterations` is a setting in `commerce_common/config.py` of the GitHub repository anthropics/commerce-agents. It limits how many rounds of tool calls the model can make in the reference shopping and merchant agents. A round is one batch of tool calls that the model issues together and that run concurrently. Once the model has used `max_tool_iterations` rounds, the runtime forces a round in which no tools are used.